Dashes in every metric column of an eval report from the `/claude-api build-eval` workflow can result from the runner writing a plain bool or number as the score while multiple metrics are declared. The report adapter looks for per-case scores only in the `grade` field of `results.jsonl`. An eval of a Claude app that tracks several quality metrics must write `grade` as a dict keyed by metric id, with no id missing on any case, as in `{"precision": 1.0, "recall": 1.0, "specificity": 0.0}`.